The 3-statement-model skill's SEC filings reference, in the model-builder plugin of Anthropic's anthropics/financial-services repository, requires a minimum of 3 years of historical data for the income statement, cash flow statement and balance sheet. A single 10-K provides 3 years of income statement and cash flow data but only 2 years of balance sheet. The third year's balance sheet is therefore pulled from the prior year's 10-K. Where quarterly granularity is needed, 10-Qs fill it in.